Connecting the autotests in a repository to their matching Qase test cases is one task of Quality Supervisor, a Claude marketplace plugin. The match is made by meaning and offered as a proposed mapping to be confirmed. Case IDs that have been confirmed are then written into the test code, following the syntax of each Qase reporter. The component that does this is `linking-test-cases`.